**Why a terminal command ignored the sandbox**

At a game studio, a build engineer watched a colleague work on a remote render machine through Claude Desktop. The studio requires a sandbox for those sessions, yet a command in the session's terminal ran with no sandbox limits.

The studio had set Claude Desktop's `sshHostSandboxUnavailable` key to `refuse`, which stops Code sessions over SSH on a host where the policy's sandbox can't start. Even with that value, these run outside the sandbox:

- MCP servers on the SSH host
- hooks
- `!` commands
- the session's terminal, including commands that Claude runs there

The key has a second limit. `refuse` gives no protection against the SSH user, against settings in that user's account, or against settings in a repository. The engineer should treat all of these as uncovered when reviewing what can run on the render machine.